**Q: I'd like help clearing a weekend's worth of unread mail. My understanding is that Claude Cowork won't send anything unless I approve it. Is that right?**

That is right, according to Anthropic's Claude Cowork product guide, which states that Claude Cowork "will never send email on your behalf without explicit confirmation on each send." In the guide's inbox triage example, the prompt asks Claude Cowork to go through unread Gmail from the last 72 hours and categorize each thread as "needs a response today," "can wait a week," "FYI only," or "escalate to [exec]." It also asks for two-sentence replies to the threads needing a response today, with the instruction "Don't send anything — just draft." You get a triage summary plus a file of draft replies to review.